Recovery from a failed check in a no-gap Docker Compose change to a Claude Enterprise MCP tunnel has two parts. It applies to steps 2–4, which start the second project's proxy, start its tunnel client and test it with tool calls. One part removes the second project, named in `NEW`, before you retry:

```bash
docker compose -p "${NEW:?}" down
```

The other part is to undo or correct the edit without delay. Skipping it leaves a risk in place, because the first project loads those same files when it restarts.